JSON outputs, set through `output_config.format` on the Claude API, govern exactly one part of an exchange: Claude's direct output. JSON outputs are one of the two structured outputs features. The schema is not applied to thinking, to tool calls or to tool results. A supported model such as `claude-opus-5-6` can therefore think freely about a request and still deliver a final response shaped by the schema.